**`transformations` is a sibling of `type` and `source`**

`transformations`, the optional field that governs oversized images in the Claude Messages API, belongs directly on the image content block. It stands at the same level as `type` and `source`. The `source` object in the example holds the image's `type`, `media_type` and `data`, and `transformations` does not go inside it.

```json
{
  "type": "image",
  "source": { "type": "base64", "media_type": "image/png", "data": "..." },
  "transformations": { "oversized_image": "error" }
}
```

This block asks the API to reject the request if the PNG would be resized.